**One shared condition, several platform-specific ones**

Only one feature adds upgrade work on both platforms of self-hosted Claude Managed Agents: a separate database role for migrations. On Docker Compose, agent identity is the other feature that does so. On Kubernetes, three more have that effect, namely the Files API, the egress gateway and a sandbox image of the operator's own. A deployment that matches any of these follows Anthropic's additional "Customized deployments" steps while preparing the new release.